**Q: We'd like to break down usage and spend by claude.ai Project from a Ruby script. Which SDK version do we need, and can we do it by tag too?**

Use Anthropic Ruby SDK 2.20.0 or later. That release, dated 2026-12-10, added claude.ai Project filtering and grouping to the usage and cost reports. It also added Project tag filtering and grouping to the same reports, so tags work as a breakdown as well.

Two more additions came in 2.20.0. The Admin API gained support for Project tags, and beta telemetry destinations gained `delivery_health.traces`. At that release the `delivery_health.traces` addition was on the beta resource only.